**Retrofitting failure reporting onto a working Python tool loop**

How much of an existing Claude API agent must be rewritten to report tool errors? Only the part that runs the tools and builds their results. Errors join successes in one list, `tool_results`. The history still gains `{"role": "assistant", "content": response.content}` followed by `{"role": "user", "content": tool_results}`, and `client.messages.create` is called again with the longer `messages`. The condition that keeps the cycle running is also the same as before:

```python
while response.stop_reason == "tool_use":
```